Bursty Claude API traffic with quiet gaps can let a 5-minute prompt cache entry expire between requests. An entry with the 1-hour lifetime, set with `"ttl": "1h"` in `cache_control`, survives such gaps, but storing it costs twice the base input price. The default 5-minute entry costs only 1.25 times base to store. That difference is the cache write premium, and it is why the 1-hour option has to be read more often to earn back its cost.